**Silent workflow agents restart automatically**

When a subagent in a Claude Code dynamic workflow goes quiet for too long, Claude Code launches it again with the identical prompt, without any action on your part. Edits made to files before the stall are not undone, so the new attempt finds them in place. You can spot such a restart in the `/workflows` view: the agent's detail reads `attempt 2 (stalled)` and its name carries the suffix `(retry 1)`.